An MCP host reading a `skills/list` result will find no marker saying that one Agent Skill sits inside another. If the inner skill is listed, it gets a regular entry of its own, and its `uri` simply begins with the same path as the outer skill's. A server can also publish the inner skill by explicit reference instead of through the listing. SEP-2640 (MCP Skills Extension, created 2026-04-23) describes this treatment of nested skills by saying that publication is flat.